**One teammate's work kept going, and the other's server quit**

An engineering manager switched off phone and browser access to local coding sessions, then got two different reports. Tomás's terminal session was still working. Wen's process had exited.

Both were using Remote Control, which links a local Claude Code session to claude.ai/code or the Claude mobile app. When organization policy turns it off mid-session, the outcome depends on how it was started:

- **`/remote-control`, `claude --remote-control`, or auto-connect (connecting when a session starts):** the session carries on without Remote Control, and Claude Code archives it at claude.ai. This was Tomás's case.
- **`claude remote-control`:** the server stops, archives the sessions it was serving, and then exits. This was Wen's case.

Either of them can find the affected sessions again by opening their archived sessions at claude.ai/code.